**How to add an API trigger to a Claude Code routine and call it from the shell**

A routine is a saved prompt, set of repositories, and connectors in Claude Code on the web. These steps let you start one with an HTTP request through the experimental routine fire endpoint.

1. Check your account. You need a claude.ai account on Pro, Max, Ultra, Team, or Enterprise, and Claude Code on the web must be enabled.
2. Create the routine at claude.ai/code/routines if it does not exist yet. The endpoint runs existing routines.
3. Open the routine for editing. Under **Select a trigger**, click **Add another trigger** and choose **API**.
4. Click **Generate token** in the modal window. Copy the bearer token right away, because it appears one time and cannot be retrieved afterward.
5. Copy the full URL that the web UI provides next to the token. Most integrations keep both values as secrets and call the endpoint directly.
6. If you build the URL yourself, take the routine's identifier from the URL in the modal window. The path parameter is named `routine_id`, but its value starts with `trig_`, not `routine_`.
7. Set `ROUTINE_ID` to that identifier and `ROUTINE_TOKEN` to the token, then send the request:

```bash
curl -X POST https://api.anthropic.com/v1/claude_code/routines/$ROUTINE_ID/fire \
  -H "Authorization: Bearer $ROUTINE_TOKEN" \
  -H "anthropic-version: 2026-10-21" \
  -H "Content-Type: application/json" \
  -d '{"text": "Sentry alert SEN-4521 fired in prod. Stack trace attached."}'
```

The response gives the new session's ID and URL.